**Eligibility confirmation is always needed, new terms sometimes**

Every platform that serves Claude to its own customers needs its account team to confirm eligibility before using Claude Opus 5.6 under legacy zero data retention (Legacy ZDR). Whether it also accepts an agreement varies. If the account team confirms all its offerings are non-promptable, or if terms it signed in the past cover Claude Opus 5.6, it can go without. Otherwise it must accept the Platform Zero Data Retention terms.